The `/macro-rates` command of the LSEG Financial Analytics Plugin, in Anthropic's anthropics/financial-services repository, declares this argument hint:

```
argument-hint: "<country e.g. US> [timeframe e.g. 5Y]"
```

The country is required, and the listed examples are US, DE, GB, JP and CH. A timeframe for the historical series is optional and defaults to 3Y when the user gives none. Claude is also told to ask about specific indicators of interest, which the user may leave out.